Egress, meaning outbound network traffic, is controlled by your VPC and firewall rules in a self-hosted Claude Managed Agents sandbox (beta). With no restrictions in place, a tool execution that has been compromised is free to contact arbitrary external hosts. The recommended setup permits outbound connections to the endpoints your tools require and blocks everything else, and configuring it is the developer's job.